**Q: First time contributing to Anthropic's TypeScript SDK. Which branch should my pull request point at, and is there anything to do before I request review?**

Point it at the repository's default branch. The `CLAUDE.md` contributor guide in anthropics/anthropic-sdk-typescript says that branch is `main` in the public repository. Anywhere else, the guide tells you not to assume the name and to look it up with this command:

```sh
gh repo view --json defaultBranchRef
```

Before you ask for review, rebase onto the current base branch. The guide's reason is practical: a stale base shows up in the PR as changed files that are unrelated to your work.